The survey explorer artifact, as described in Kevin Martin's article "How the Claude Code team uses Artifacts" (December 16, 2026), was built by a user researcher to explore free-text survey answers. An artifact is anything Claude makes for a user, for example a dashboard or small interactive tool. This one began as a snapshot, the kind of data Martin associates with ephemeral, short-lived artifacts. By his account, its topic list and filters were worth keeping, so the next day they moved into the team's permanent research tool.